Settings helpers are the Level 1 objects of the Zoom Video SDK for Windows that configure devices and behavior. The partner-built Zoom plugin in anthropics/knowledge-work-plugins lists four getters on the root `IZoomVideoSDK`; note that the device test getter starts with a capital G.

```
getAudioSettingHelper()
  enableAutoAdjustMicVolume(), enableStereoAudio(), setEchoCancellationLevel()
GetAudioDeviceTestHelper()
  startMicTest() / stopMicTest(), startSpeakerTest() / stopSpeakerTest(), playMicTest()
getVideoSettingHelper()
  enableHDVideo(), enableMirrorEffect(), setVideoQualityPreference()
getShareSettingHelper()
  enableGreenBorderWhenSharing(), setShareScreenSetting()
```